**Do we need AWS for EFS if we use Claude through Google Cloud?**

*Our team runs on Claude Models on Google Cloud (Anthropic managed). A colleague said Enterprise Frontier Safeguards means S3 and AWS KMS. True?*

Not on your platform. For Enterprise Frontier Safeguards (EFS), the beta Zero Data Retention offering built on customer-owned storage, Claude Models on Google Cloud (Anthropic managed) uses Google services for both pieces. Your bucket is in Google Cloud Storage. Your customer-managed encryption keys (CMEK) are in Google Cloud KMS. The pairing your colleague described, Amazon S3 with AWS KMS, belongs to Claude Platform on AWS. Note the platform name, too: Claude Models on Google Cloud (Google managed) is listed separately, with EFS access obtained through your Anthropic account team.